# Live Transcription in the Zoom Video SDK for Web: Languages, Events and History

Live transcription turns speech in a Zoom Video SDK for Web session into caption text. The Zoom plugin, a partner-built Claude plugin for planning, building and debugging Zoom integrations in Anthropic's knowledge-work-plugins repository, includes a guide to the feature. Four ideas from that guide describe how the feature presents itself to a developer.

Languages are represented by an enum, a fixed set of named values, called `LiveTranscriptionLanguage`. Code refers to a language by member name, for example `LiveTranscriptionLanguage.English`. The members the guide spells out are English, Spanish, French, German, Italian, Portuguese, Russian, Chinese, Japanese and Korean, and it indicates that further values exist beyond these ten.

Events are how the SDK notifies an app about transcription. The guide singles out five as key: `caption-message`, `caption-status`, `caption-enable`, `caption-language-lock` and `caption-host-disable`.

Caption text comes in two kinds, told apart by the `done` flag on each caption message. Interim text, marked `done=false`, is still being updated. Final text is marked `done=true`. The guide's sample code updates interim results in place and displays final ones permanently.

History is the last idea. Among its key points the guide lists handling large histories, and it cautions that `getFullTranscriptionHistory()` may return a Promise, the JavaScript object that stands for a value delivered later. An app that calls this method has to allow for that kind of return value.